At a travel booking startup, an application security analyst knows things that a generic scan would not: which services matter most to the business, and how the repositories are arranged. She wants review results that take this knowledge into account.

Context-aware review is the feature of Rubrik Code Guardian meant for that need. Rubrik Code Guardian is an AI code security service in which Claude reviews a secure copy of a customer's GitHub or Azure DevOps repositories. Its Claude Marketplace listing says that context-aware review lets a team apply its own business and repository context, so results fit how that team builds and ships. The context comes from the customer's side: the analyst's team applies what it knows about its business and its repositories, and the review's results are meant to reflect it.